Tomás administers Claude for a food distributor with an Enterprise organization. Colleagues have heard that there is a new way Claude is being brought together and have asked what changes for them. His security counterpart wants recommended practices to read as well.

What they have heard about is the new unified Claude experience, which Enterprise organizations can set up and manage. Three resources cover it. The guide "The unified Claude experience: what admins need to know" is aimed at people in his role. The Help Center article "Set up and manage the new unified Claude experience for your Enterprise organization" deals with setup and management. The guide "Claude Cowork and unified Claude security best practices" is the one to pass to his security counterpart. All three appear under "Learn more" on Claude Academy's "Set up and govern Claude" page.